# Design note: who decides whether Claude asks before changing Google Drive

A team that uses the Google Drive connector in Claude can't rely on a single switch for approvals. The setting that applies depends on where the work starts and on the plan.

**Conversations started in Chat.** When the message box shows both **Chat** and **Cowork**, a conversation begun in **Chat** has no **Permission mode**, the message box setting that offers choices such as **Manual** and **Auto**. There, Claude follows the connector's **Tool permissions**, the per-tool settings on the **Google Drive** page under claude.ai/customize/connectors/yours. People who want prompts in **Chat** should keep the tools that make changes at **Needs approval**.

**Scheduled tasks.** Approval mode is set per task. Someone who wants to approve every Drive change selects **Manual** on each scheduled task that uses Google Drive. The prompt shown during a run deserves care, because **Allow for all scheduled runs** carries forward: later runs can use that tool without asking. Reversing it means opening the scheduled task, setting it to **Manual**, and removing any approval under **Always allowed**.

**Team and Enterprise plans.** Organization roles add another layer. An Owner or Primary Owner can limit the approval choices that members have. On these plans Claude can also still ask before it makes a change, even when the tool is at **Always allow** or the mode is **Auto**. A workflow on Team or Enterprise therefore shouldn't assume that either setting removes every prompt. An Owner also has to add Google Drive for the organization before it appears in members' connector lists, and each member then connects their own Google account.